The `id` of a Claude Tag Bundle Target, the object in the Claude API's beta Claude Tag resources that represents one Bundle attached to one Slack channel or workspace, starts with `btgt_` and is opaque. No two Bundle Targets have the same `id`. The value is also stable: a given Bundle and a given target always produce the same `id`, including after a detach and a new attach.